A bike shop's Claude-powered support agent has a stock lookup tool that it rarely uses. The developer rewrites the tool's description to encourage calls, reruns the eval, and the score rises. The column counting tool calls, however, reads the same as last round. She is tempted to bank the gain and make the next edit.

The Claude API skill's hill-climbing workflow (`/claude-api hillclimb`), which improves an app through repeated change-and-rescore rounds, advises pausing here. The engagement rate is how often the targeted mechanism fired. A score that moved while that rate stayed put is probably noise or an artifact of the harness, the code that runs the eval.

She should find out which of the two explains the rise before stacking another change on top.